Google Cloud (Anthropic managed) serves the Claude API's beta Delete Session endpoint under `claude.googleapis.com`. A DELETE request there permanently deletes a Managed Agents session. The Google Cloud project and the workspace ID both sit in the URL path, with `locations/global` between them, and `/invoke/v1/sessions/$SESSION_ID` closes the path.

```bash
curl https://claude.googleapis.com/v1/projects/$ANTHROPIC_GOOGLE_CLOUD_PROJECT/locations/global/workspaces/$ANTHROPIC_GOOGLE_CLOUD_WORKSPACE_ID/invoke/v1/sessions/$SESSION_ID \
    -X DELETE \
    -H 'anthropic-version: 2026-10-21' \
    -H 'anthropic-beta: managed-agents-2026-04-01' \
    -H "Authorization: Bearer $(gcloud auth application-default print-access-token)"
```